**Version history of "/feedback is disabled by your organization's policy"**

This Claude Code message changed at two versions. Before v2.1.302, its full text was `/feedback is disabled by your organization's policy. Contact your organization admin to enable it.` Before v2.1.319, an earlier refusal of a report by the feedback service didn't produce the message. The current full text points to the public issue tracker at https://github.com/anthropics/claude-code/issues, and both an organization policy and an earlier refusal can trigger it.